**I assumed the MuuMuu Domain plugin runs as a local program on my machine and talks to the registrar from there. Have I got that right?**

No, the connection is remote. GMO Pepabo's MuuMuu Domain plugin reaches the Muumuu Domain registration service through a remote MCP server, MCP being the protocol by which an AI application calls a service's tools. According to GMO Pepabo, this arrangement lets users securely integrate Muumuu Domain with external AI applications. The company also says that operations previously done in the service's management screen can be completed inside an AI workflow. Its examples include checking owned domains and their expiration dates, changing nameservers, switching auto-renewal on or off and configuring DNS records.